# Reviewing a REVIEW.md change for Code Review

A teammate proposes this root `REVIEW.md` for Claude Code's Code Review. A line holding only `@` and a name is meant to pull that file's contents in when `REVIEW.md` is read from a protected branch. The repository root contains `review-security.md`, and the skill's body says "Report at most five Nits."

```markdown
# Review instructions

@Review-Security.md
@docs/review-rules.md
See [API rules](review-api.md).

<!-- skill added last sprint
@.claude/skills/api review/SKILL.md
```

**`@Review-Security.md`.** The case is wrong. Names must match exactly and contain no spaces. Nothing beside `REVIEW.md` has this name, so the line remains plain text and the check run won't list it as skipped.

**`@docs/review-rules.md`.** Only skill files can be included from a subdirectory. Move this file to the repository root.

**The link.** A Markdown link isn't an include, so write `@review-api.md`. Keep that line in the root file, because an `@` line placed inside `review-security.md` or a subdirectory `REVIEW.md` stays plain text. Skill files are handled differently.

**The skill line.** The HTML comment above it is never closed. Comments and `<pre>`, `<script>`, `<style>`, or `<textarea>` blocks above a skill line must be closed, and the line can't sit in a code fence. The space in `api review` also leaves the line as unreported plain text.

**The Nit cap.** Nits are minor findings. Code Review won't cap them or exclude findings on the strength of a skill's text, so the cap belongs in `REVIEW.md` or a file beside it.

After the files are moved and the folder is renamed:

```markdown
# Review instructions

Report at most five Nits per review.

@review-security.md
@review-rules.md
@review-api.md
@.claude/skills/api-review/SKILL.md
```